`OfUserMessage` is the variant of `anthropic.BetaManagedAgentsEventParamsUnion` that sends a user message to a Claude Managed Agents session in the Go SDK (beta namespace). It points to `anthropic.BetaManagedAgentsUserMessageEventParams`, whose `Content` is a slice of content unions. For text, an entry sets `OfText` to a `BetaManagedAgentsTextBlockParam` pointer with the words in `Text`.

```go
_, err = client.Beta.Sessions.Events.Send(ctx, session.ID, anthropic.BetaSessionEventSendParams{
    Events: []anthropic.BetaManagedAgentsEventParamsUnion{{
        OfUserMessage: &anthropic.BetaManagedAgentsUserMessageEventParams{
            Content: []anthropic.BetaManagedAgentsUserMessageEventParamsContentUnion{{
                OfText: &anthropic.BetaManagedAgentsTextBlockParam{Text: "Review the auth module"},
            }},
        },
    }},
})
```